An administrator who likes lean configurations wants to keep one sign-in return address and skip the two odd-looking ones. Staff sign in through a browser, she reasons.

The Entra app for the Microsoft 365 connector for Claude Desktop in Claude for Government should have all three redirect URIs, even when the need is unclear:

```text
http://localhost
ms-appx-web://Microsoft.AAD.BrokerPlugin/APPLICATION_CLIENT_ID
msauth.com.anthropic.claudefordesktop://auth
```

`http://localhost` is the standard loopback redirect for browser sign-in. Microsoft Entra sends its response to a temporary listener on the member's own machine, so it never leaves the device.

The other two enable brokered sign-in, which goes through the operating system's account broker on Windows and macOS devices that meet the brokered sign-in requirements. Brokered sign-in carries the device-identity claim that Conditional Access policies such as **Require compliant device** evaluate. `APPLICATION_CLIENT_ID` stands for the app's **Application (client) ID**.